A social media coordinator is paying a video creator to talk about a new app. The creator has sent over a caption, and the coordinator needs to know whether the way it marks the post is enough, and whether the same caption works on a second platform.

Influencer content is one of the four "disclosure overlays" in the marketing-claims-review skill, part of the product-legal plugin in Anthropic's claude-for-legal repository. An overlay is a fact pattern that brings an additional disclosure regime. For influencer content, the skill tells Claude to research the current tagging, clarity and conspicuousness requirements for the channel and audience. The research is therefore tied to the specific channel where the post runs and the people who will see it.

The coordinator pastes the caption after `/product-legal:marketing-claims-review`. The skill reviews words only, so the video's visuals remain a human judgment.